**Writing a function that runs on an agent lifecycle event**

Code that should run at a lifecycle event, such as just before a tool executes, is written in the Claude Agent SDK for Python as an async function with three parameters. In order, they are the input data, a tool use ID that may be `None`, and a context object. Such a function is a hook, and the module `claude_agent_sdk.types` supplies its annotations: `HookInput`, `HookContext` and the return type `HookJSONOutput`.

```python
from claude_agent_sdk.types import HookContext, HookInput, HookJSONOutput

async def my_hook(input_data: HookInput, tool_use_id: str | None, context: HookContext) -> HookJSONOutput:
    ...
```